**Q: A teammate told me Claude Opus 4.5 got deprecated. Is that true, and does it mean our app is already broken?**

Your teammate is right about the deprecation. Anthropic announced on November 23, 2026 that Claude Opus 4.5 was deprecated, in a changelog notice for API accounts titled "Claude Opus 4.5 is now deprecated." Deprecation came ahead of retirement, which is the point at which requests to the model fail on a given platform. The notice told API users to move apps that call Claude Opus 4.5 to a newer model before it retires. On the Claude API, the notice set retirement for January 22, 2027, about two months after the announcement, and named `claude-opus-5-5` as the model ID to switch to.